**Q: I'm new to the Dreams feature in the Claude API. When a dream produces its result, where does that result actually end up, and how does the dream point me to it?**

The result is held in a memory store. In the beta Dreams API, a dream is an asynchronous job that uses past sessions to produce a reorganized version of a memory store, and the dream has a field called `outputs`. An entry in `outputs` references the memory store that holds the dream's result.

Two type names describe this. `BetaDreamOutput` is an entry in `outputs` that references the store, and `BetaDreamMemoryStoreOutput` is the memory store holding the result, as an entry in `outputs`. You can check the output memory store with `GET /v1/dreams/{dream_id}`.